**Migration checklist: a C# project that references an old `Anthropic` NuGet package**

Two different libraries have been published on NuGet under the name `Anthropic`. Releases numbered 3.X and below were the tryAGI SDK, built by the community. As of version 10+, the name belongs to the official Anthropic SDK for C#, and the community library lives at `tryAGI.Anthropic`. Work through these steps before bumping the version.

1. **Read the version in your project.** A 3.X or lower reference means your code was written against the tryAGI client.
2. **Choose a library.** To stay on the former client, change the package reference to `tryAGI.Anthropic`. To adopt the official SDK, continue below.
3. **Check the target framework.** The official SDK needs .NET Standard 2.0 or later. It gives C# applications access to the Claude API and offers `IChatClient` integration.
4. **Install the package.**

```bash
dotnet add package Anthropic
```

5. **Write one call in the official SDK's shape and run it.** A request is a `MessageCreateParams` object passed to `client.Messages.Create`:

```csharp
using System;
using Anthropic;
using Anthropic.Models.Messages;

AnthropicClient client = new();

MessageCreateParams parameters = new()
{
    MaxTokens = 1024,
    Messages = [new UserMessageParam { Content = "Name three prime numbers." }],
    Model = Model.ClaudeOpus5_6,
};

var message = await client.Messages.Create(parameters);

foreach (var block in message.Content)
{
    if (block.TryPickText(out var textBlock))
    {
        Console.WriteLine(textBlock.Text);
    }
}
```

6. **Update the code that reads replies.** The response's `Content` is a collection of blocks. Loop over it, call `TryPickText` on each block, and read `Text` from the blocks for which the call succeeds.